Retrieving the survey report for a Zoom event requires a scope whose name refers to sessions rather than events: `zoom_events:read:list_session_surveys`. The names of two neighboring OAuth scopes match their reports more directly, with `zoom_events:read:chat_transcripts` for chat transcripts and `zoom_events:read:custom_report` for the custom report. Any of the three can also take the `:admin` ending. These mappings come from the Zoom Events Reports table in the Granular OAuth Scopes reference that the partner-built Zoom plugin for Claude carries in Anthropic's knowledge-work-plugins GitHub repository.